A rubric is what the Claude Managed Agents harness grades and iterates against when a job is kicked off with an outcome. Its criteria should be explicit and independently gradeable. "A good report" fails that standard, while "a CSV with a numeric `price` column per SKU" meets it. Having no rubric yet is not a reason to skip the outcome: a starter can be drafted from the job description and tuned afterward.